**System card versus announcement for Claude Opus 5.6**

The system card and the announcement are two separate Claude Opus 5.6 publications on anthropic.com. Safety evaluations and deployment decisions for the model belong to the system card, at https://www.anthropic.com/document/claude-opus-5-6-sonnet-5-6-system-card. The announcement is the launch post, found at https://www.anthropic.com/claude-opus-5-6-and-sonnet-5-6. A reader after evaluation results should open the first link.